**I'm new to Next.js and trying to add Zoom video calls to my site. How do I make sure the SDK only loads in the browser?**

You have two options, according to the framework-integrations guide in the partner-built Zoom plugin from Anthropic's knowledge-work-plugins repository. The guide says the Zoom Video SDK (`@zoom/videosdk`) must run client-side, and for Next.js it lists either the `'use client'` directive or `dynamic(..., { ssr: false })`, where `ssr` stands for server-side rendering.

In the guide's App Router example, the video page component starts with the directive, ahead of its imports:

```tsx
// app/video/page.tsx
'use client';

import { useEffect, useState, useRef } from 'react';
import ZoomVideo, { VideoClient, Stream, VideoQuality } from '@zoom/videosdk';
```